Nothing shows up on the plant nursery's calendar, even though the reply clearly names a tool and its arguments. The developer described the tool to the model and expected the delivery slot to be created automatically.

In a hand-written agent on the Claude API, `claude-opus-5-6` requests a tool through a `tool_use` block, and the developer's code executes it. A small Python dispatcher with one branch per tool does the job:

```python
def run_tool(name, tool_input):
    if name == "create_calendar_event":
        return {
            "event_id": "evt_123",
            "status": "created",
            "title": tool_input["title"],
        }
    return {"error": f"Unknown tool: {name}"}
```

The loop calls it as `run_tool(block.name, block.input)` for a `tool_use` block. Arguments are read by key, as in `tool_input["title"]`. The hardcoded result is a placeholder for the nursery's real calendar call. Each added tool gets another `if name == ...` branch, and an unrecognized name falls through to the error dict.